# How to run a Claude Code session with a high cache hit rate

Claude Code's prompt cache lets the API reuse the unchanged start of each request, called the prefix, instead of processing it again. The fewer changes you make in the middle of a task, the more often requests hit that cache.

1. **Choose the model first.** Caches are not shared between models. If you switch partway through, the new model recomputes the full request, identical content included, and you wait through a slow uncached turn.

2. **Set the effort level at the same time.** Most models keep a distinct cache for each effort level, which makes a mid-session effort change as disruptive as a model switch: the entire request is recomputed. Some models are exceptions and retain the cache across effort changes.

3. **Use plan mode and skills as the work requires.** Claude Code appends the instructions for plan mode and for skill loading as conversation messages, so the cached prefix stays intact. Two cases involve a model switch, however. With `opusplan`, toggling plan mode can switch between Opus and Sonnet. When a skill's `model` value applies and differs from the session's current model, that turn counts as a switch, unless the skill uses `context: fork`, which sends the value to a subagent with its own cache.

4. **Hold `/compact` for a natural break.** Compacting the conversation is one of the actions that can make the next request miss the cache, so run it between tasks, not during one.

As an illustration, a developer fixing a bug and then writing a feature would pick the model and effort level on opening the session, finish the bug fix, run `/compact`, and then begin the feature.